The finance lead at a small consultancy asks how much one automated research request could cost at worst. The developer cannot say, because the planning agent picks the number of helpers as it goes.

That is how a Managed Agents orchestrator team works (beta `managed-agents-2026-04-01`). Fan-out, the number of workers spawned, is data-dependent: the orchestrator decides, and nothing in the prompt fixes a ceiling. The guardrail is a session `budget`, an enforced cap on the whole team's list cost across every thread, orchestrator and workers together. List cost is token cost at public list rates. If a bad question sent the orchestrator spawning workers without end, the session would pause at the cap instead of running up the bill, and the cap can be raised afterward.

In the Python SDK, this argument to `client.beta.sessions.create` sets $10, with the amount in cents:

```python
budget={"type": "limit", "max_list_cost": {"currency": "USD", "amount": "1000"}}
```